Contract review at a commercial leasing company runs through an AI pipeline that compares clauses across dozens of linked agreements. Its developer wonders whether to reach straight for the model aimed at the hardest problems.

On Claude Platform, the recommended starting point for most workloads is the latest Claude Opus model. She should build a set of evals, meaning test cases scored against her own requirements, and run them on that Opus model. If results fall short, the next step is to raise the effort and run the evals again.

Claude Fable 5.2 comes in when the Claude Opus model at higher effort still doesn't meet the requirements. It is built for demanding reasoning and long-horizon agentic work. To try it on the Claude API, she sets the model ID to `claude-fable-5-2` and reruns the same evals.